**Is there a way to make Claude quit generating as soon as it writes a marker word of my choosing?**

Yes. Pass your marker strings, called stop sequences, in the `stop_sequences` parameter of the Claude Messages API. When Claude emits one, generation ends, `stop_reason` is `"stop_sequence"`, and the separate `stop_sequence` field holds the string that fired. In Python:

```python
client = anthropic.Anthropic()
response = client.messages.create(
    model="claude-opus-5-6",
    max_tokens=1024,
    stop_sequences=["END", "STOP"],
    messages=[{"role": "user", "content": "Generate text until you say END"}],
)

if response.stop_reason == "stop_sequence":
    print(f"Stopped at sequence: {response.stop_sequence}")
```

Check `stop_reason` before relying on the marker, since a response can also finish for another reason, such as `end_turn` or `max_tokens`.